Claude Opus 5.5 turns uploaded financial documents into three deliverables: a working financial model with probability distributions across a range of modeled scenarios, an interactive scenario explorer, and a clear action plan. The analysis is built on the inputs the user provided and on general financial principles. It does not account for the user's full financial picture, tax situation or personal circumstances in the way that a licensed advisor would.